Marta runs finance at a twelve-person software company. She already uses Claude for drafting and analysis, and her company's tax records live in Anrok. She wonders whether Claude can work with those records directly, so that she doesn't have to copy figures from one window into another.

The Claude marketplace lists a plugin named Anrok at claude.com/marketplace/plugins/anrok. Its one-line description is "Read and update Anrok tax data", which covers both directions: Claude can look up what is stored in Anrok, and it can make changes there. The plugin works through a set of named tools, among them `get_transaction`, `list_filings` and `create_customer`.

To set it up, Marta opens the listing and uses its "Add to Claude" button, which opens in a new tab, and then connects Anrok.